# Code review: collecting files from a code execution response

**Context.** A Python SDK script calls the Claude API with `claude-opus-5-6` and the `code_execution_20250825` tool, asking for a matplotlib chart. The submitted helper receives the client and the response, and is meant to find the chart and save it:

```python
def save_outputs(client, response):
    for item in response.content:
        if item.type == "server_tool_use":
            print(item)
```

**Comment 1: wrong block type.** A `server_tool_use` block records a command that Claude ran. The response interleaves those blocks with tool result blocks and then ends with Claude's text. File IDs live in the results, so the loop should select `bash_code_execution_tool_result` blocks.

**Comment 2: check the inner type.** Each such block has a `content` object. Confirm that its `type` is `bash_code_execution_result` before reading further. That object has its own `content` list, and every entry in the list has a `file_id`. Only files that Claude saved to its output directory, exposed to the command as `$OUTPUT_DIR`, are listed.

**Comment 3: nothing is downloaded.** The result supplies IDs, and the Files API supplies the bytes. `retrieve_metadata` gives the filename, `download` fetches the content, and `write_to_file` stores it locally.

Suggested replacement:

```python
def save_outputs(client, response):
    for item in response.content:
        if item.type == "bash_code_execution_tool_result":
            result = item.content
            if result.type == "bash_code_execution_result":
                for output_block in result.content:
                    file_id = output_block.file_id
                    file_metadata = client.files.retrieve_metadata(file_id)
                    file_content = client.files.download(file_id)
                    file_content.write_to_file(file_metadata.filename)
```

**Comment 4: keep the container ID.** The response also has a top-level `container` object. Its `id` is worth storing, since a later request can reuse the same container with it.